A help desk lead at a school district is tired of walking to classrooms to restart frozen phones. She wants a maintenance panel that can restart a desk phone, sync the desk phones, and change which provision template a device uses, all through the Zoom Phone API.

Those three actions have three separate granular OAuth scopes, according to the scopes reference in the Zoom plugin from Anthropic's knowledge-work-plugins repository. Reboot a desk phone is listed with `phone:write:reboot_device`. Sync deskphones is listed with `phone:write:sync_device`. Update provision template of a device is listed with `phone:update:device_provision_template`, which uses the update action where the other two use write. Every one of them ends in `:admin` or `:master`, for example:

```
phone:write:reboot_device:admin
phone:write:sync_device:admin
phone:update:device_provision_template:admin
```